Leo, a warehouse planner, has been messaging Claude privately in Slack without ever signing up for anything. One day Claude asks him to connect a Claude account, and he thinks something broke.

This is expected from Claude Tag (Claude in Slack, on Team and Enterprise plans) when `Who can tag Claude` is on its default, `Anyone in your connected Slack workspaces`. Someone who hasn't connected a Claude account can DM Claude Tag one-to-one for a limited time on the organization's bill. Slack guests are excluded from this. Afterward Claude Tag asks the person to connect an account, and their one-to-one DMs then run on that account.

Leo can connect one to continue the private chat. In a group DM he can ask without connecting an account, and the per-person limits don't apply there.